**Our team's template starts every Claude Managed Agents session with a `user.message` for context and then a `user.define_outcome` for the goal. Is that the intended pattern?**

No. A session is kicked off with one of those two events, never both, so the template needs to pick.

Decide by looking at what the job produces. When the result is one checkable deliverable, such as an artifact, a report or a PR, `user.define_outcome` is the default. It carries a `description` of the task and a rubric, the harness grades each iteration against that rubric, and the agent revises until the work passes. The alternative kickoff is `user.message`, which simply sends text such as "Review the auth module". In the TypeScript SDK, either event goes in the `events` array of `client.beta.sessions.events.send`.